Surely a model whose name is the same on both sides needs no translation, reasons a developer at a chess-coaching app. The company relay calls one model by a house name and knows `claude-sonnet-5` by its usual ID, so the developer lists only the first. The self-hosted Claude Managed Agents server then refuses the puzzle-hint agent, which names `claude-sonnet-5`.

Under the `gateway` provider, `inference.gateway.model_map` maps each model ID that an agent can name to the ID that the model gateway expects. The server refuses any model without an entry, so a model with a matching name needs one too. Every value is quoted:

```yaml
inference:
  gateway:
    model_map:
      claude-opus-5-6: "corp-claude-opus"
      claude-sonnet-5: "claude-sonnet-5"
```

After the edit to the settings file, the developer restarts the servers so the new entry takes effect.